**Case Study: Tracing Unexpected Admin Access After a Claude Enterprise Migration**

An organization on Claude's Enterprise plan moved forty members from the built-in User role to "Custom," with permissions delivered through groups synced from its identity provider (IdP) by SCIM. The next day an analyst mentioned that she could see a billing section in Organization settings.

The Owner traced her access. On Organization settings > Members he looked up her groups, then checked which roles those groups were assigned to. Organization settings > Roles showed that one of them granted a billing admin permission, and Organization settings > Groups showed the groups assigned to that role and the members of each.

For the analyst, the cause was a single wrong membership. The Owner had her removed from the finance group in the IdP. Since the permission would be removed only on the next sync, he clicked "SCIM sync" in the Groups section, which forces an immediate sync instead of waiting for the scheduled one.

The same audit exposed a larger problem: several groups had been assigned to the wrong roles. He chose to roll back. First he turned off the organization-level features that had been enabled for the migration. Then he changed the affected members back to User, their previous built-in role. They regained the static User permissions immediately, and custom role permissions stopped applying to them.

With everyone on their earlier access, he corrected the roles and group assignments and migrated the members to "Custom" again.